After a weekend conference, an event planner has a stack of attendee feedback in Jotform. She wants to read through it, see how answers differ, and hand a spreadsheet of certain entries to the catering manager.

The Form Creator plugin for Claude covers all three tasks, according to its marketplace listing. It can review responses, compare answers, and export selected submissions to CSV or Excel. A submission is one response that a form received. Because the export works on selected submissions, the planner can choose the entries that matter to the caterer and request either file format.

The plugin needs a connected Jotform account and works with forms that the user can access, so she would connect the account through which she reaches the feedback form.